**Fable on Bedrock with `eu` routing. Which version?**

Claude Fable 5.2. Its base ID on Amazon Bedrock is `anthropic.claude-fable-5-2`, and it takes the `global`, `us` and `eu` routing prefixes, so the inference profile ID you want is `eu.anthropic.claude-fable-5-2`. The two earlier versions, Claude Fable 5.1 (`anthropic.claude-fable-5-1`) and Claude Fable 5 (`anthropic.claude-fable-5`), are limited to `global` and `us`. None of the three Fable models is listed with `jp` or `au`. These entries come from Anthropic's table for the `bedrock-runtime` endpoint, and AWS's Anthropic model cards can differ because AWS adds prefixes during a model's life.